Priya maintains a billing service and gets a nightly automated code review, but she cannot tell whether tonight's report remembers last night's. She wants the answer in fields a script can check.

The Claude Cookbook scheduled repository reviewer recipe (Claude Agent SDK for Python, published August 26, 2026) solves this with a second JSON schema for follow-up reviews. `FIRST_REVIEW_SCHEMA` requires `review_id`, `verdict` and `findings`. The follow-up schema merges in three more required properties:

```python
CONTINUITY_PROPERTIES = {
    "previous_review_id": {"type": "string"},
    "previous_finding_ids": {"type": "array", "items": {"type": "string"}},
    "resolved": {"type": "array", "items": {"type": "string"}},
}
FOLLOW_UP_REVIEW_SCHEMA = FIRST_REVIEW_SCHEMA | {
    "properties": FIRST_REVIEW_SCHEMA["properties"] | CONTINUITY_PROPERTIES,
    "required": [*FIRST_REVIEW_SCHEMA["required"], *CONTINUITY_PROPERTIES.keys()],
}
```

The first two fields point back at the earlier review, and `resolved` lists earlier finding ids that no longer apply. Merging keeps the shared half in one place, so Priya's two schemas cannot drift apart.